Two Go services at a ski resort share a lot of pasted code. The guest concierge chat condenses long conversations with Claude, and a developer copies its request into a new lift-status agent. He swaps the edit for one that removes outdated lift lookups but leaves this line untouched:

```go
Betas: []anthropic.AnthropicBeta{"compact-2026-01-12"},
```

That line names the wrong beta. In the Claude API, `compact-2026-01-12` is the beta for compaction, the `BetaCompact20260112EditParam` edit in the Anthropic Go SDK. The two clearing edits, `BetaClearToolUses20250919EditParam` (old tool results) and `BetaClearThinking20251015EditParam`, require `context-management-2025-06-27`. The lift-status agent's `BetaMessageNewParams` therefore needs:

```go
Betas: []anthropic.AnthropicBeta{"context-management-2025-06-27"},
```

The request is still sent with `client.Beta.Messages.New`. Any change to the edit in `ContextManagement` calls for a check of `Betas`.